Claude Cowork, found in the Claude desktop app, is built for multi-step, longer-running work. The tasks it targets share three traits: they span several tools, they take a while to complete, and they end in a real artifact. Cowork is designed to carry that whole arc end-to-end, from the first step to the finished output.